A cautious owner of a Claude Platform application may doubt a taste metric that a model grades. The evidence that earns trust is a comparison: a person labels a few dozen cases independently, the grading model scores the same cases, and the rate at which they match is reported. A rate far under roughly 90% on clear-cut cases sends the judge prompt back for revision, and its scores should not steer changes until then. This step is calibrating the judge against human labels.